**What database connection checks come before an upgrade of self-hosted Claude Managed Agents from 0.18.0 to 0.20.0? We run PgBouncer and wrote our own connection strings.**

Both parts of your setup need attention.

Find out which mode PgBouncer uses. If it's in transaction mode, change how your servers connect before you upgrade, or sessions can end permanently. The same holds for Azure's built-in PgBouncer.

Then check the connection strings that you wrote, because some forms stop the server from starting. While you have them open, confirm that each string that uses a password has `sslmode=verify-full` or `require_auth=scram-sha-256`. The second option works only if your database and any pooler support SCRAM authentication.